Several students got a question right, and an enrichment teacher wonders what to do with them while others review. The teacher guide of the `k12-check-for-understanding` skill in Anthropic's `anthropics/k12-teacher-skills` repository gives correct answers a next step too. Each item shows "✓ Correct answer:" followed by an interpretation table with three columns: Response, What it suggests, and Suggested next step. The table has one row per answer choice.

The correct-answer row looks like this:

```html
<tr class="correct-row">
  <td>[Correct answer]</td>
  <td>Student [what they can now do, per the confirmed focus]</td>
  <td>[What extends or advances this]</td>
</tr>
```

The middle cell says what the student can now do, measured against the confirmed focus of the check. The last cell tells her what extends or advances that skill, and the remaining rows handle the other choices.